The 3-statement-model skill in Anthropic's anthropics/financial-services repository includes two ratios of debt to capital among its core credit metrics. Debt / Total Cap is Total Debt / (Total Debt + Equity) and measures capital structure. Debt / Equity is Total Debt / Total Equity and measures financial leverage. Like the skill's other credit metrics, Claude shows them on the Balance Sheet tab only when the user prompts for them or the template explicitly requires them.